**Since I set `service_tier="auto"`, I can't tell afterward where the request ended up. Does the response say?**

It does. A Claude Messages API response includes a `usage` object, and its `service_tier` field names the tier that was assigned to the request, for example `"priority"`. In the Anthropic Python SDK it looks like this:

```python
client = anthropic.Anthropic()

message = client.messages.create(
    model="claude-opus-4-8",
    max_tokens=1024,
    messages=[{"role": "user", "content": "Hello, Claude!"}],
    service_tier="auto",
)
print(message.usage.service_tier)
```

Reading this field is useful because `"auto"` only asks for Priority Tier when capacity is available and otherwise falls back. Priority Tier needs an existing capacity commitment, which Anthropic no longer sells, and service tiers are a legacy feature.